The inventory-planner skill in Anthropic's Small Business plugin sets a threshold for seasonal adjustments. Its seasonality reference tells Claude to compute an adjustment only when at least 400 days of sales history are available. That span gives a full year plus enough overlap to compare the same weeks year over year. With anything shorter, Claude is told not to compute a multiplier and to ask the business owner instead.